**Q: Okay, I've got my agent and my environment created in Python. What's the call that actually starts a Managed Agents session?**

Use `client.beta.sessions.create` from the Anthropic Python SDK. Pass a reference to the agent and the environment's ID, as in this minimal example, which also enables `async_tools`:

```python
session = client.beta.sessions.create(
    agent={"type": "agent", "id": agent.id, "version": agent.version},
    environment_id=environment.id,
    async_tools={"type": "enabled"},
)
print(session.id, session.status)
```

In this code, `client` is `anthropic.Anthropic()`, `agent` came from `client.beta.agents.create`, and `environment` came from `client.beta.environments.create`. The returned session exposes `session.id` and `session.status`. You need `session.id` next, because `client.beta.sessions.events.send` takes it as `session_id` when you send a user message.